**When a pinned proxy does not reach the agent in WSL**

A proxy pinned at a loopback address, or a Linux distribution that already has a proxy setting of its own, keeps the pin from applying to a Code session in Windows Subsystem for Linux (WSL). Outside those two cases, Claude Desktop on 3P 20.24353.0 or later has the session's Claude Code engine follow `egressProxyUrl` or `egressProxyPacUrl` when either is configured. A TLS-intercepting proxy adds one task: its root certificate has to be installed inside the WSL distribution.